**Websites embedded in an MCP App**

Embedded websites in an MCP App load under different rules depending on the kind of Claude connector. For a directory connector (an MCP server listed in Anthropic's directory), they load only if two things are true: the listing has the Verified label, and the listing allows the websites' origins. For a custom connector (a server added by URL), where the feature is available, embedded websites load only after the person allows them in a conversation.